The notes kept by a bookshop's inventory agent have grown messy. One supplier's ordering rule appears three times in slightly different words, and another note still describes a process the shop dropped months ago. The developer who maintains the agent wants both kinds of clutter handled. If the agent runs on Claude Managed Agents, dreaming addresses each. Dreaming is a research preview, announced May 6, 2026, that reviews an agent's past sessions alongside its memory store and produces a reorganized version of that memory. According to Anthropic, the two problems get different treatment during the reorganization: duplicate entries are merged, and stale entries are replaced. The repeated rule is a case for merging, and the outdated process note is a case for replacement.